A session pattern, in Claude Agent SDK hosting, describes how long a container lives relative to the sessions it serves, and that relationship is the basis for choosing one. Where the container runs is a separate question. Anthropic's hosting cookbook in the `anthropics/claude-cookbooks` GitHub repository addresses it with deployable code for local Docker, Modal, and Kubernetes.